While drafting next year's technology plan, a product director needs to know whether other organizations intend to stretch their AI systems further or hold steady. The survey behind the 2026 State of AI Agents Report, run by Anthropic with the research firm Material and summarized on December 9, 2025, asked over 500 technical leaders about their intentions. It found that 81% of organizations planned to tackle more complex AI agent use cases in 2026. Those plans included developing agents for multi-step processes, named by 39%, and deploying agents for cross-functional projects, named by 29%. These figures describe plans for 2026 as respondents reported them, so the director should cite them as intentions and not as completed deployments.